Setting `max_tokens=16000` on every call of an agent loop does not cap that loop at 16,000 output tokens in total. In the Claude Messages API the parameter is an output limit for a single request, and a loop with interleaved thinking, where Claude reasons between tool calls, sends a new request each time it returns a tool result. The feature that covers the turn instead of the request is the task budget, which gives Claude a target for the turn.